**What `claude-mythos-5-2` shares with the Claude Fable 5.2 migration**

`claude-mythos-5-2` (Claude Mythos 5.2, for verified organizations) inherits four breaking changes from the Claude Fable 5 to Claude Fable 5.2 move, unaltered, for anyone coming from Claude Mythos 5:

| Area | Rule on Claude Mythos 5.2 |
|---|---|
| `tool_choice` | Forced `any` or `tool` returns a 400 error |
| History | Editing earlier turns invalidates thinking blocks |
| Computer use | `computer_toolset_20260801` replaces `computer_20251124`, which returns a 400 error except on Amazon Bedrock |
| Advisor tool (beta) | The advisor must be Claude Fable 5.2 or Claude Mythos 5.2 |